During long debugging sessions, Pavel wanted a small readout in Claude Code showing how full the context window was, meaning how much of the space for the conversation had been consumed. His status line script did its own arithmetic to reach a percentage, and he never quite trusted the result.

Claude Code 2.1.6 (January 13, 2026) added two fields to status line input, the data that a status line receives, for easier context window display:

```text
context_window.used_percentage
context_window.remaining_percentage
```

The first gave the share of the context window already used, and the second gave the share remaining. Pavel deleted his calculation and had the script show `context_window.remaining_percentage` directly, while a teammate who preferred a number that counts upward displayed `context_window.used_percentage`.